Backfill does not exist for Claude Managed Agents webhooks. An event goes only to the endpoints subscribed to its `data.type` at the moment it is emitted. One emitted while nothing was subscribed is never delivered, and adding the subscription afterwards does not bring it back. Events emitted while an endpoint was disabled are not replayed either. Subscribe to a type before you need it, in the Console under Manage -> Webhooks, as there is no programmatic endpoint-management API yet.